The `client.beta.environments` namespace is where the Ruby SDK reads and retires Claude Managed Agents environments (beta). `list` needs no arguments and returns the environments. `retrieve` fetches a specific one by ID. `archive` and `delete` take the environment ID as well: archiving makes it read-only while existing sessions continue, and deleting works only if no sessions reference it.

```ruby
environments = client.beta.environments.list
env = client.beta.environments.retrieve(environment.id)
client.beta.environments.archive(environment.id)
client.beta.environments.delete(environment.id)
```